A customer with an existing Anthropic commitment can apply it to Claude usage in a partner's platform, or can pay as you go instead, provided Anthropic bills its Claude Platform organization directly and that organization is linked. Not every credit qualifies, since some can't be used. The partner's own subscription, if it charges one, arrives as a separate bill. These are the terms of linked billing (beta) in Warp.